**Q: If I pass `limit: 20` when listing message batches from TypeScript, do I have to write my own loop to reach batch number 21?**

You don't. The Claude API paginates its list methods, meaning results arrive in pages, but the Anthropic TypeScript SDK can walk through those pages for you. Put the list call directly in a `for await ... of` loop, and the SDK fetches more pages automatically as the loop needs them:

```typescript
let count = 0;
for await (const messageBatch of client.messages.batches.list({ limit: 20 })) {
  console.log(messageBatch);
  count++;
}
console.log(count);
```

The loop yields individual items across all pages, so it continues past the twentieth batch until the list ends. If you'd rather control each fetch, await the list call to get a single page instead.